**Why Jamf chose Claude Enterprise**

Claude Enterprise was Jamf's choice after the company evaluated several enterprise AI platforms on model quality, data privacy, administrative controls, cost and ease of adoption. Anthropic's case study explains that building on an API would have required engineering resources and produced a tool primarily accessible to technical users. Claude Enterprise instead offered a secure, immediately deployable interface that any employee could use on day one, with enterprise-grade controls that met Jamf's SOC 2 and ISO-27001 compliance posture.